A bicycle mechanic named Ravi wants a repeatable way to see where Claude is dependable in his trade. The Verification Test in Claude Academy's Next Token Prediction lesson gives him three probes.

Probe 1 tests the capability zone: he asks for an explanation of a popular, well-documented concept, such as how gears work, notes the fluency and spot-checks the content. Probe 2 is specificity under pressure: he asks for five checkable specifics, such as sources, an author, exact figures or a URL, verifies each, scores accuracy out of five and notes how confident any fabrication sounded. Probe 3 shows sampling in action: he repeats the exact request in a fresh conversation and compares the two outputs. As a stretch goal, he re-runs Probe 2 in a tool with citations enabled, like Research mode in Claude, and scores it again.